# Troubleshooting: a Claude API request with tools uses more tokens than my text explains

**Symptom.** After adding a `tools` parameter to a Claude API request, the token counts look larger than the prompt and reply alone would suggest.

**Read the counts first.** A tool use response includes both input and output token counts in `usage`, like any other Claude API response. Compare those with your estimate, then check the causes below.

**Cause 1: tool content is made of tokens.** Tool names, descriptions and schemas in `tools` are sent to the model. So are `tool_use` blocks (Claude's structured calls, present in responses and in requests) and `tool_result` blocks (the outputs your code returns in requests).

**Cause 2: the API adds a system prompt.** Whenever `tools` is used, the API automatically includes a special system prompt that enables tool use. Its tokens are separate from those in Cause 1 and are added to normal input and output tokens when the total cost is calculated. The size depends on the model and on `tool_choice`, the setting that governs whether Claude must call a tool.

**Cause 3: the model or `tool_choice` changed.** One count applies to `auto` or `none`, and another to `any` or `tool`. On every model that has both counts listed, the second is higher. Claude Opus 4.7 has the largest listed prompt: 675 tokens under `auto` or `none`, and 804 under `any` or `tool`.

**A common surprise.** These per-model counts assume at least one tool is provided, so `none` with a tool supplied still carries the prompt. The addition falls to 0 tokens when no `tools` are provided and the tool choice is `none`.